**Design note: placing skills in a monorepo for Claude Managed Agents**

*Context.* Our sessions run on the Claude Managed Agents beta (`managed-agents-2026-04-01`) in Anthropic-hosted `anthropic_cloud` environments and mount the monorepo from GitHub. A skill is a directory with a `SKILL.md` of instructions, and those under the root `.claude/skills/` are announced to the agent at session start.

*Why the skills stay in the repository.* Our build and test conventions, review checklists and deploy runbooks belong with the code, and a pull request should update them alongside it. Keeping them as repository skills means that a developer and an agent who clone the repository work from identical instructions.

*Root directory budget.* The scanner announces the first 64 skill directories and silently drops any beyond that. We keep the root set small and put the skills that sessions rely on early, since no error would tell us that one was cut.

*Package-level skills.* A skill at `packages/foo/.claude/skills/lint/SKILL.md` is invisible at start. It appears once the agent uses the built-in `read` tool on a file under `packages/foo/`, and it then stays available until the session ends. A `cat` of the same file through bash does not count. Any skill that must be known from the first message therefore goes at the root.

*Frontmatter.* The parser is forgiving. CRLF line endings are fine, and a `SKILL.md` without frontmatter is still announced, using its directory name and an empty description. We require a description anyway, because requests are matched against it. Authors should know that a long description is flattened to one line and truncated past 2,000 characters.